"Think in Ensembles" is a key principle of the Intuition Pumps skill for scientific problem ideation in Anthropic's bio-research plugin. It says that a scientist choosing a problem is picking a family of possible projects, not a singular path. The principle adds that flexibility is essential. It is the fourth of seven principles the skill lists.